At a mobile studio, the QA lead wants testers to tap through iPhone builds by hand inside Claude Desktop while Claude sticks to the code. Testers currently begin each session by typing a request that Claude leave the simulated phone alone, and they often forget.

An administrator on a Team or Enterprise plan can enforce it with the managed setting `disableMobileSimulatorTools`:

```json
{
  "disableMobileSimulatorTools": true
}
```

This blocks Claude's tools for controlling and capturing devices in the iOS Simulator pane, the Code tab pane where an iOS app runs and is tested. The pane stays usable for the user's own taps, so manual testing carries on. The value must be the JSON boolean `true`. If the administrator writes the string `"true"` in quotes, the setting is ignored.